Halving the output tokens that a request asks for, from 128,000 to 64,000, is the fix when a model gateway or Amazon Bedrock throttles or refuses the larger figure. The issue concerns `claude-opus-4-6` and `claude-opus-4-7` in a self-hosted Claude Managed Agents deployment coming from 0.16.0 or earlier. Make the change for those models by setting `max_tokens: 64000` under `models.settings`.